The closing lines of the slow-command reminder, a system message that asks Claude Opus 5.6 to finish long tests, builds, and scripts sooner, preserve the model's ordinary caution:

```text
Before deleting something you didn't create, look at what it contains, and ask first if it holds anything the user didn't mention. Still ask for authorization when you normally would, and keep working if the user asked you to.
```

The request for speed therefore leaves deletion checks, authorization requests, and a user's instruction to continue in force.